Five study-coaching skills and one connection to studytote.com come with a single plugin in the Claude plugin marketplace. The skills are named whats-due, study-coach, flashcard-review, exam-prep and assignment-coach. The link to studytote.com is provided by the Studytote MCP server. According to its listing on claude.com, the plugin that connects this server and adds these five skills is Studytote.